`model: null` marks a row in a Claude Enterprise Analytics API cost or usage report, grouped by `model`, whose usage or cost isn't attributed to any model. Code execution and some flat fees are examples. Such a row can also carry `context_window: null`. For some rows before November 1, 2026 (UTC), the API gives `model: "no-model"` in place of the null. The two values mean the same thing, so handle them identically.